Starting a new session is how updated repository skills reach an agent in Claude Managed Agents (beta). While a cloud session keeps running, a freshly pushed edit under `.claude/skills/` in its mounted GitHub repository is not loaded as a skill update, and adding a second repository triggers no search for skills in it. Both outcomes follow from the same rule: the repository skill scan runs once, at session start, against the state checked out at that moment.